A research agent that should keep its active context smaller than the default allows can have the Claude Messages API summarize earlier than 150,000 input tokens. The threshold can come down as far as 50,000 tokens and no lower, and it can only be measured in input tokens. The setting responsible is `trigger`, a field of the `compact_20260112` edit that enables beta threshold compaction (header `compact-2026-01-12`). In Python, a 60,000-token threshold is passed to `client.beta.messages.create` like this:

```python
context_management={
    "edits": [
        {
            "type": "compact_20260112",
            "trigger": {"type": "input_tokens", "value": 60000},
        }
    ]
}
```